An `environment_id` identifies the environment that a Claude Managed Agents session uses, and creating a session requires one. The environment is a configuration template for spinning up containers in Anthropic's infrastructure. Being reusable, it does not have to be defined again for each session. The operational work around those containers falls to Anthropic, which handles scaling, container lifecycle and work orchestration.